Claude Models on Google Cloud (Anthropic managed) carries one warning about stopping scheduled deployments, the Claude Managed Agents (beta) resources that start agent sessions on a cron schedule. A deployment keeps running after its creator's Google Cloud access is revoked. It stops when it is paused, which can be undone, or archived, which is terminal. In the Python SDK, the two alternatives are:

```python
client.beta.deployments.pause(deployment.id)
client.beta.deployments.archive(deployment.id)
```